`user.email_address` is always `null` in the `session` envelope returned by the Claude Compliance API's local session messages endpoint, which serves transcripts of sessions on users' machines to Claude Enterprise organizations. That endpoint does not resolve email addresses, so a `null` there does not mean the account was deleted. To get the address, join `user.id` against the local session list endpoint or the retrieve endpoint, `GET /v1/compliance/apps/sessions/local/{session_id}`.